Elin's media startup reaches Claude through Google Cloud (Anthropic managed). She wants to look up one environment and has been trying to work out which header should carry her project and workspace.

Both go in the URL path. For the beta Get Environment endpoint on Google Cloud (Anthropic managed), the host is `claude.googleapis.com`, and the usual `/v1/environments/{environment_id}` path follows an `invoke` segment:

```bash
curl https://claude.googleapis.com/v1/projects/$ANTHROPIC_GOOGLE_CLOUD_PROJECT/locations/global/workspaces/$ANTHROPIC_GOOGLE_CLOUD_WORKSPACE_ID/invoke/v1/environments/$ENVIRONMENT_ID \
    -H 'anthropic-version: 2026-10-21' \
    -H 'anthropic-beta: managed-agents-2026-04-01' \
    -H "Authorization: Bearer $(gcloud auth application-default print-access-token)"
```

The location segment in this call is `global`. Authentication is a bearer token printed by `gcloud auth application-default print-access-token`. Elin sets `ANTHROPIC_GOOGLE_CLOUD_PROJECT`, `ANTHROPIC_GOOGLE_CLOUD_WORKSPACE_ID` and `ENVIRONMENT_ID`, then runs the command.